A developer at a podcast production studio sketches a design in which Zoom tells her server that something happened and the server then asks Zoom for more details. She is leaning toward the app type that only receives notifications, since it needs no OAuth tokens.

That type, Webhook Only, would cover half of her design, because it makes no API calls. The App Types reference in the partner-built Zoom plugin for Claude, in Anthropic's knowledge-work-plugins repository, says of it: "Use this when you ONLY need events. Otherwise, add webhooks to General App or S2S." S2S stands for Server-to-Server OAuth.

Since she needs to receive events and call APIs, she adds webhooks to one of those two. A Server-to-Server OAuth app suits backend calls for the studio's own account, and a General App suits calls made on behalf of users.